**Session tools update in a multiagent session: partial reach**

A session tools update on an existing Claude Managed Agents (beta) multiagent session changes the tools of the agent that the session runs, and only part of the change carries over to the other agents. New `allowed_domains` and `blocked_domains` lists on that agent's web tools apply to all of them, each from its next turn. Which tools the other agents have enabled, and the permission policies on those tools, stay as they were. Altering either one means updating each agent and then starting a new session.